**In the ticket-deflector skill's refund walkthrough, once I approve the reply that promises a refund, the money goes out on that same approval, right?**

It doesn't. The refund-request example for the ticket-deflector skill, in Anthropic's Small Business plugin, has two separate owner approvals. First the owner approves the draft reply. The PayPal refund is issued only after the owner answers Y to a second, distinct prompt, which names the amount, the customer's name and email address, and the transaction ID. With the example's made-up data, the prompt reads:

> "Issue refund of USD 64.00 to Sarah M. (sarah.m@email.com) for transaction PP-3847-XXXX? Reply Y to proceed."

The owner replies Y, and the refund is then issued via PayPal.